**`block.name`: dispatching Claude's tool calls**

`block.name` identifies which tool a `tool_use` block from the Messages API is asking for. A manual loop should route on it explicitly, sending each name to its handler. The Claude Cookbook's Python zoom-tool loop has one tool, `zoom`, and this branch is where further tools would be routed. Any other name is answered with an error result, which lets a model that hallucinated a tool recover.

```python
if block.name != "zoom":
    tool_results.append(
        {
            "type": "tool_result",
            "tool_use_id": block.id,
            "content": f"Unknown tool: {block.name}",
            "is_error": True,
        }
    )
    continue
```